Sending easy turns to a cheaper model, or upgrading partway through, never fails the preserved-thinking prefix check by itself, since the conversation before each `thinking` block has not been edited. The Claude API does evaluate the switch separately, though. A block's `signature` records which model produced it, and the API asks whether the current model reads blocks from that one; a block it cannot read is dropped, not rejected. This separate test is the model check, reported as `model_binding_mismatch`.